In its upstream step, the `/create-docker-mcp-tunnel` command of Anthropic's mcp-tunnels plugin does one of two things: it scaffolds a verifiable FastMCP sample server, or it wires up an MCP server the user already has. The upstream is the server that the tunnel leads to. Next, the command writes `mcp-proxy.yaml` and a `docker-compose.yaml`, with digest-pinned images and the cloudflared tunnel agent.